**Reading a text file that exceeds the usual size limits (TypeScript Agent SDK)**

The `Read` tool normally applies size limits, but Claude can go beyond them for a text file when there is enough space left in the session's context window. The input field for this is `allow_large`, declared in the `FileReadInput` type as an optional boolean:

```typescript
allow_large?: boolean;
```

Check the installed version before expecting it: the minimum is Agent SDK v0.3.296, and that SDK release ships with Claude Code v2.1.296 bundled.